**Where does piloting fit in Anthropic's retail AI guide, and how am I supposed to pick what to pilot?**

"Launch a pilot" is Step 2 of Anthropic's Enterprise AI Transformation Guide for Retail. For choosing projects, the guide asks for pilots that show AI's versatility across different business functions, that keep risk low while teaching the organization as much as possible, and that create momentum for adoption across the whole enterprise. The risk it names specifically is risk to brand reputation and customer satisfaction. It also says pilots should align with both business objectives and customer experience priorities. A successful retail pilot, in the guide's description, delivers quick wins, builds organizational capability and demonstrates a clear return on investment.